**Q: What goes in `content` when I answer a `screenshot` call from Claude's browser use tool? Can I paste the base64 in as text?**

Return an image block. For `browser_toolset_20260801`, a `tool_result`'s `content` is either a string or a list of content blocks. Members such as `navigate`, `read_page`, `left_click` and `type` return text, while `screenshot` returns an image. In Python, with `png_base64` holding your encoded viewport capture and `block` the call being answered:

```python
result = {
    "type": "tool_result",
    "tool_use_id": block.id,
    "toolset_name": "browser",
    "content": [
        {
            "type": "image",
            "source": {"type": "base64", "media_type": "image/png", "data": png_base64},
        }
    ],
}
```

Navigation and tab-management results need one more piece in a real executor: a `browser_state` block, which reports tab details such as `tab_id`, `title`, `url` and `active`.